**Q: Which errors are specific to listing a connector's requesters, and where in the response do I find the code?**

The Claude API's List Connector Request Requesters endpoint (`GET /v1/organizations/connector_requests/{directory_connector_id}/requesters`) has one error code of its own: `too_many_connector_requests`, which arrives with HTTP status 400. Read it from `error.details.error_code` in the response body.

Look at that field and not only at the status, since a 400 can have another cause here. For a key that covers a parent's linked organizations, for example, an `organization_id` that is neither a UUID nor an `org_`-prefixed ID also returns 400. The general HTTP errors that any method can return apply as well. The endpoint is in the beta Connectors API, available only to Claude Enterprise organizations.